A Go tool, run by the Anthropic SDK's tool runner, might open its own OpenTelemetry span around a database query and find that span outside the tool span. More generally, SDK spans fall under your spans when the SDK call is made inside one of them, and a correctly set up tracer provider is needed in either case. For the Go tool, the fix is to start the query span from the value that the tool runner hands to the tool, its `ctx`.